At `tool.check`, the permission-verdict event, Claude Code's sec-default mod handles two organization-specific cases. The call of a settings `mcp_tool` hook that is or may be the organization's, as told by `next.origin.hookOwner`, goes past the user tier, where a person's plugins sit. It does so in the `.catch` too, since a refused hook is skipped. Separately, a person's plugin does not load by itself a skill that the organization has a person approve.